A freelance translator researching terminology loses whole afternoons wading through sponsored links before she finds anything useful. She wants a place to look things up that is not built around advertising. You.com, a productivity platform that uses Claude and other large language models, is committed to a user-centric, ad-free experience, and Anthropic's customer story says that commitment is resonating strongly with users. Bryan McCann, You.com's CTO at the time, put the benefit in terms of time: "Users accomplish tasks in minutes that used to take hours of searching and scrolling." The story says this shift drives satisfaction and positions You.com as a trusted, efficient alternative in the search and productivity landscape.